The author of a car-rental rebooking agent on `claude-opus-5` wrapped the whole agent loop in a catch-all handler, expecting any exception in his browser code to land there. Timeouts never did. The run simply went on.

The browser toolset in the Claude Python and TypeScript SDKs (beta) sorts exceptions raised by a driver member or the SDK into three cases:

- `ToolError`: Claude reads its message as an error result, and the run continues.
- Any other exception except `ToolsetUsageError`: Claude reads an error result formatted as `ClassName: message` in Python or `Error: message` in TypeScript, and the run continues.
- `ToolsetUsageError`: Claude reads nothing, and the run stops.

His timeouts fell into the second case. To control the wording Claude sees, he can catch them in the member and raise `ToolError` (throw it in TypeScript) with his own text.